A property-management agent pulls monthly utility bills from provider websites. The files arrive on disk, but the browser status that comes back after each download never says where the file was saved.

In the browser toolset, in beta in the Anthropic Python and TypeScript SDKs, that location is the download's `path` in the state report. The SDK includes it only when two conditions both hold. The file policy's `expose_download_paths` (`exposeDownloadPaths` in TypeScript) must be true, and the file must be inside the download directory.

```python
from anthropic.tools.browser import BetaLocalFilePolicy

policy = BetaLocalFilePolicy(
    upload_roots=["/task/uploads"],
    download_dir="/task/downloads",
    expose_download_paths=True,
)
```

Once this is passed as `file_policy`, a bill saved in `/task/downloads` is reported with its `path`. One saved elsewhere still has none. A downloaded file should not be read into the conversation until a person decides to.